**A reviewer rejected my pull request for reading `message._request_id` from an Anthropic Python SDK response. He says underscore means internal, hands off. Is he correct?**

Not for this property. In the Anthropic Python SDK, `_request_id` is public even though its name starts with `_`. It holds the value of the `request-id` response header on objects returned by most methods, such as `client.messages.create()`, and it is the identifier to include when you report a request to Anthropic.

Your reviewer's rule does hold for the rest of the SDK. Other properties, methods and modules with an `_` prefix are private unless they are documented otherwise. So the `_request_id` line can stay, and its public status says nothing about any other underscore-prefixed name.